An IP specialist at a robotics firm is stuck on one word in a patent claim. Read narrowly, it misses the company's gripper; read broadly, it covers it. Deciding what a claim term means is claim construction, and the fto-triage skill in the ip-legal plugin of Anthropic's claude-for-legal repository leaves that job to the attorney. Where a term could be construed narrowly or broadly and the choice changes the infringement read, Claude flags the term and notes both constructions. It is told not to pick one silently.

The specialist also asks about customers who perform some of the claimed steps themselves. This freedom-to-operate triage handles indirect infringement (induced or contributory) and divided infringement as flags only. Claude notes that they may apply and require patent counsel, and it does not attempt a full analysis.